**Continuous evals in the Test stage**

Continuous evals (evaluations) define the Test stage of the AI-native software development lifecycle (SDLC) in Claude Academy's AI-native SDLC playbook. They are woven through implementation, so evaluation runs alongside the work. The traditional SDLC positions its checks differently, placing quality assurance (QA) gates at the boundaries between stages.